A normal reply from Claude can arrive with no explanation of a prompt cache miss attached, because the Messages API attempts the comparison with the previous request on a best-effort basis and does not hold up or reject a request over it. Consider a very long conversation in which one message far down the list was edited. That change may sit beyond the comparison horizon, so no precise location is reported. Cache diagnostics then sets the `cache_miss_reason` type to `unavailable`.